Sending old thinking blocks back to the Claude API sometimes adds nothing to the bill and nothing to context window usage. That happens when the blocks come from earlier turns and the model's behavior is to strip them, as is the default for Claude Haiku 4.5. Such blocks are also left out of the `max_tokens` count. The exemption is specific to stripped blocks, because thinking from earlier requests of the turn still in progress is billed as input.